**Is `continue_` a typo? The CLI expects `continue`, so do I have to rename the key myself before returning it from a Python hook?**

The trailing underscore is intentional, and you don't rename anything. In hook return values for the Python Agent SDK (`claude-agent-sdk`), write `continue_` in your Python code. The SDK automatically converts it to `continue` when it sends the value to the CLI.

The field is part of `SyncHookJSONOutput`, the synchronous hook output type. It is an optional `bool` for whether to proceed, with a default of `True`.

```python
from typing import Any
from claude_agent_sdk import HookContext


async def stop_here(
    input_data: dict[str, Any], tool_use_id: str | None, context: HookContext
) -> dict[str, Any]:
    # Sent to the CLI as "continue"
    return {"continue_": False, "stopReason": "Not proceeding"}
```